**I've wired up chat with an `entryId` from the Zoom plugin's Android examples. I assume the scheduled callback service takes an `entryId` too?**

That assumption doesn't hold for the Android Contact Center examples in the Zoom plugin (anthropics/knowledge-work-plugins). Chat and video do identify themselves in `ZoomCCItem`, the object passed to `service.init`, through `entryId`: the chat pattern writes `entryId = chatEntryId` and the video pattern writes `entryId = videoEntryId`. The scheduled callback service uses a different field, `apiKey`:

```kotlin
ZoomCCItem(
    apiKey = callbackApiKey,
    sdkType = ZoomCCIInterfaceType.SCHEDULED_CALLBACK,
    serverType = CCServerType.CCServerWWW
)
```

So when adapting your chat code for callbacks, replace the `entryId` line with `apiKey` and change `sdkType` as well.